A Claude API limit, whether on monthly spend or on request rate, states the maximum usage allowed and carries no guarantee of minimum capacity. The limits are designed to prevent abuse of the API, cut down on unintentional overspend and distribute resources fairly among users. They are also meant to have as little impact as possible on common customer usage patterns.